**The plugin is on my laptop, so it covers my SSH sessions in the Claude desktop app too, right?**

*I installed security-guidance locally and assumed Desktop carries it over to the server I connect to.*

Don't rely on that, because a copy on your own computer isn't always enough. The security-guidance plugin's reviews are implemented as hooks, and the Claude desktop app doesn't always send a plugin's hooks to the remote machine. For an SSH session, install the plugin on the remote machine itself, then start a new session. The prerequisites apply on that remote machine: Python 3.7 or later on `PATH` (3.10 or later for the agentic commit review) and a git repository for the diff-based reviews. When you check whether reviews are running, look for the plugin's log on the remote machine as well.